**Q: My understanding is that the Yelp plugin in Claude can book a table at any restaurant I find through it. Is that right?**

Not quite. The Yelp plugin for Claude does handle reservations, but only for supported restaurants. At a supported restaurant, you can check reservation availability and book a table on Yelp. The plugin's listing in the Claude marketplace states the condition directly: "For supported restaurants, you can check reservation availability and book a table on Yelp." A restaurant appearing in your search results is therefore not enough on its own. Reservation checking and booking depend on that restaurant being one of the supported ones.